A platform engineer running Python 3.13 installs Sierra's benchmark and watches every run crash inside an audio module. She also plans to chart the results later and wonders what else is missing.

The eval-audit-and-sweep skill's tau2-bench reference, in the Picking the Right Model workshop (anthropics/cwc-workshops), covers both gaps. According to the reference, tau2-bench on Python 3.13 needs one additional package. Without it, every `tau2 run` crashes in `voice.utils.audio_preprocessing`. The fix is:

```bash
pip install audioop-lts
```

The second gap affects the plotter, which charts the results of the sweep (the same eval run across several models and thinking or effort settings). It depends on matplotlib, which is not among tau2's dependencies, so installing tau2-bench does not bring it in. She adds it separately:

```bash
pip install matplotlib
```